MCP Apps is an extension to the core Model Context Protocol (MCP) specification. It lets MCP servers return interactive HTML interfaces, such as data visualizations, forms and dashboards, that a host application renders directly in the chat. Host support for MCP Apps varies by client, and the MCP client matrix lists the clients that support it.